The peek panel in Claude Code's agent view (research preview) lets you check on a background session and reply to it without attaching. In v2.1.205 it began opening with the session's full status sentence and, for a session waiting on you, the exact question above the reply input. In v2.1.207 it began opening with the sentence that the row truncates, and it showed a blocked session's wait as a single line such as `waiting 3m` instead of prefixing the same timestamp to both the status sentence and the question.